**`jsonb` key ordering in `PostgresSessionStore`**

`PostgresSessionStore`, the reference Postgres adapter for session transcripts in the Claude Agent SDK for TypeScript, stores its entries as `jsonb`. That column type reorders object keys on read-back. The `SessionStore` contract explicitly permits this, since `load()` has to return entries that are deep-equal to what was stored, not byte-equal. A project that needs byte-stable storage can change the column to `json`, which preserves the text as-is, or to `text`.